A machine learning lead has thousands of stored records of agent runs and no time to read them all for recurring mistakes. Anthropic's article "Don't let infrastructure slow down your agent build" says transcripts make a self-improving loop possible, and that many of the agents Anthropic deploys use one. A second agent looks for common failure modes across many transcripts and turns the most important ones into evals. It then hillclimbs on those evals, iterating toward better results by adjusting the first agent or its architecture. Some evals should stay out of this loop as a holdout set, which shows whether the agent is improving or overfitting. The article points to "Automating eval design and hillclimbing with Claude" for setting this up with Claude Code.